A Claude Office add-in manifest can be valid and still be rejected or ignored on upload to Microsoft 365 Admin Center. In that case the claude-for-msft-365-install plugin has the admin identify the symptom, such as an ID that already exists or a re-upload that changes nothing, and make the matching fix by editing `manifest.xml` directly. Each edit is followed by re-validation. Both the first check after generation and the check after an edit use the same `office-addin-manifest` command:

```bash
npx --yes office-addin-manifest validate manifest.xml
```